A security operations manager has analysts who spend most of each shift sorting real alerts from noise. Before proposing an AI assistant for that first pass, he wants to know what speedup anyone has reported, and on which models.

Anthropic gave a number for its own internal platform, CLUE (Claude Looks Up Evidence). CLUE is a Claude-powered detection and response system that triages alerts and runs log investigations from natural-language requests. Anthropic reported 5-10x time savings compared to manual triage, drawn from 30 days of usage. That multiple came from about 12,000 automated queries and 27,000 tool calls, set against an estimated 1,870 hours of manual work. Anthropic noted that the results were generated using Claude Sonnet and Opus models. The figure describes Anthropic's own environment, where CLUE connects to internal Slack messages, documentation, code repositories and data warehouses.